**Tuning finished after eight rounds, and I still have an untouched third slice of eval cases. Score all eight versions on it for a complete table?**

No, score just two: the baseline you started from and the version that won. That untouched slice is the held-back test slice from the optional three-way split in eval hill-climbing, the loop where you improve a Claude-powered app by running an eval, changing something and running it again. It gets run when the loop ends, which for you is now, and the intermediate versions are left out of that run.

The result you report is the test-score delta, baseline versus winner, with a confidence interval on each score. This step applies only if you set up the three-way split.